**Impel before and after Claude: the reported numbers**

Impel is a medium-sized automotive company in North America with nearly 500 employees, more than 150 of them in customer-facing rep roles. Its products are vertical AI solutions for dealers and OEMs, including digital voice assistants that answer dealership calls. The figures below come from Anthropic's case study of the company.

**New-product ramp time.** Before, reps took 3 to 6 months to get comfortable with a new product. After, the average is 1 month of structured roleplay and certification. The change came with a dealer roleplay agent built with Claude. It plays a dealer in character over speech-to-text and text-to-speech, offers custom tracks from sales through support, rates each session on objection handling, rapport, product knowledge and next steps, and DMs the scorecard in Slack.

**Escalations.** Britt DeJohn, SVP of Operations, cited up to 20% fewer escalations during the first two months of a new product or feature rollout.

**Voluntary practice.** Roughly 25% of the go-to-market organization logged in on their own time in the month before the case study, beyond certification requirements.

**Monthly dealer business reviews.** Account reps once spent 3 to 4 hours assembling each review by hand. Prep now takes about 30 minutes, reported as 85% less time, with Claude drafting the briefs from Snowflake.

**Support.** Impel handles 20% more support cases, and the reclaimed time goes to migrations and strategic projects.

**Build effort against alignment effort.** The roleplay agent took about 3 weeks to stand up with Claude, and DeJohn called that "the easy part." Getting go-to-market leaders aligned on scenarios and rubrics required 1 to 2 months.